The matter-close skill in the litigation-legal plugin of Anthropic's claude-for-legal repository lists three situations in which it should be used. One is a user who wants to close a matter. Another is a user who says "[matter] is done". The third is a user who needs to record how a matter ended, whether by settlement, dismissal, judgment, withdrawal or consolidation. The skill is invoked as `/matter-close`.